An organization that wants attestations from a non-Owner, while keeping that person away from the off switch of the Security posture page in claude.ai, has two things to put in place. First, the person's role type on the Members page has to be **Custom**, since custom roles do nothing for this page under role types like **User** or **Admin**. Second, the person needs a custom role whose **Admin permissions** tab has **Can manage** selected in the **Security posture** row. That setting also permits clearing attestations.